A greenhouse controller usually gets "open vents, start misting, log reading" from Claude in one turn, but one streamed reply shows the vent call intact and a misting call with half its arguments. The tools use strict tool use (`strict: true`) on a model later than Claude 5.5, and the stop reason is `schema_enforcement_failed`.

At this stop reason, the Claude API leaves out the strict call that doesn't match its schema, along with every call after it, while earlier calls can stay. Streaming leaves traces of the bad call: its block can stay open, and in Python and TypeScript a stream helper's final message can end with a `tool_use` block whose `input` is incomplete. None of these calls should run, including the intact one. The controller discards the response, resends, and executes tools only at `tool_use`.